**Q: In my browser toolset driver I catch exceptions and re-raise with `str(exc)` so the model gets the details. Any downside? And do errors kill the run?**

Stop using `str(exc)`. With the Anthropic Python SDK's `browser_toolset_20260801`, when a member tool raises `ToolError` or any other exception, the model reads its text unredacted and the run continues. Keep paths and URLs out of that text and use fixed phrases. The same rule applies to `download_failed.error`.

`ToolsetUsageError` behaves differently. It signals a mistake in your code or options, so it propagates and stops the run. An exception from `_browser_state`, your driver's report of the browser, stops the run too, so catch failures inside that method.